nav-tieout, a skill in the Fund Admin plugin for Claude, ties a limited partner (LP) statement to the fund's net asset value (NAV) pack. It recomputes the LP's capital account from the NAV components and flags any line that doesn't agree. The skill is meant to be used before LP statements are distributed.